**`plansDirectory` in Claude Code**

`plansDirectory` chooses where Claude Code stores the plan files it writes in plan mode. Its value is a string path, which Claude Code resolves relative to the project root. The key can go in any settings file: user (`~/.claude/settings.json`), project (`.claude/settings.json`), local (`.claude/settings.local.json`) or managed. It is unset by default, in which case plans go to `~/.claude/plans`. A path that resolves outside the project root also falls back to that default folder.

```json
{
  "plansDirectory": "./plans"
}
```